Two words, "this thread", are what mark the request "Add this thread to the deal" as belonging to the email path. Once the path is settled, the thread is read so that its subject line, its most recent message and the primary external contact's email address are known. In the invented sample, the most recent message is Sarah's, sent yesterday at 4:12pm. These are the first two steps, identify intent and gather context, in the log-email example of the crm-autopilot skill from Anthropic's small-business plugin.